**Q: I run our Claude Enterprise account and heard there are new ways to keep track of what we spend. What did Anthropic actually add?**

Anthropic's changelog announced new analytics and cost controls for Claude Enterprise, aimed at giving admins more visibility and control over Claude spend. There are four additions. The analytics dashboard now breaks down usage and cost by group and user. Claude Code has new value and usage tabs. Admins can ask questions about usage in plain language and get charts that they can export. Spend alerts notify admins at 75% and 90% of an organization spend limit, and notify users in the app at 75% and 95%. The changelog lists these features for the Enterprise account type.